Choosing a PDF text extractor depends on the kind of content and the size of the file, in the advice that Anthropic's pdf skill gives in REFERENCE.md (anthropics/skills). For tables and other structured data, the recommended tool is pdfplumber. For very large documents, the method to steer clear of is `pypdf.extract_text()`. When only plain text is needed and speed is the priority, the reference says the fastest tool is `pdftotext`.